The stop caused by an `exhausted` error from outside a model request is unique on the primary thread of a Claude Managed Agents (beta) session with async tools. It is the only stop at which your next message ends scripts, provided the message arrives before the thread goes idle, and even then a script that waits only on you stays open. An `exhausted` error is a `session.error` event with a `retry_status` of type `exhausted`. This stop can also come while the server starts to run any thread again, for example right after your answer or message. That restart case follows separate rules.